`claude_science_cloud_execution_disabled` is an update type within a `ClaudeOrganizationSettingsUpdated` activity, which the Claude Compliance API lists at `GET /v1/compliance/activities`. It records a change to the organization setting that keeps Claude Science from running code in Anthropic-hosted cloud environments. The optional `previous_value` gives the setting's value immediately before the change. If it is null, the organization had not set the setting, and so the setting placed no restriction on Claude Science.